**Tool definitions only count as input once, when the conversation starts, correct?**

They count every time. Each tool definition attached to a Claude API request is input on every turn, and an agent connected to a few MCP servers can easily be carrying hundreds of them. The fix is tool search with deferred loading, which loads a definition only when it is needed. Mark the extra tools `defer_loading` and put them behind tool search. Leave your 3 to 5 most used tools loaded as normal, because Claude can then call those directly without having to search for them first.